# A pairing session: picking `gateway.replicaCount` for a second MCP tunnel install

Priya and Tomás run a Claude Enterprise MCP tunnel on Helm. They are changing its certificate option, so they will deploy a second install with the new option and later remove the current one.

**Tomás:** Our install uses the defaults. Can the second one do the same?

**Priya:** Not yet. A default install runs two tunnel clients, meaning pods here, though hosts count too. Two defaults make four, and one can be refused once all installs total more than three. Both installs count toward the tunnel limits, so the second gets `gateway.replicaCount` of `1`.

**Tomás:** Does that one pod sit idle until we cut over?

**Priya:** No. While both installs are connected, any request can go to either.

**Tomás:** Our other tunnel already runs three clients. Does `1` work there?

**Priya:** That would be four again. On that tunnel we first lower one install's count and apply the change, and then we add the second install.

**Tomás:** Is there a shorter setup, since the tunnel exists?

**Priya:** We follow the Helm setup from start to end, as another install of an existing tunnel, with the new option and the count we chose. A Docker Compose install would follow its full setup in the same way.

**Tomás:** When can the old install go?

**Priya:** After the second install passes the setup page's tool call test. Moving added hosts waits for that test too. Early removal is the exception, and our CAs don't meet its conditions.

**Tomás:** Then we stay at one pod?

**Priya:** Only if we choose to. With the first install gone, we can raise the count to the value it had and apply that change.